**Sometimes after a command Claude only gets a short preview and a file path instead of the output. What controls that in Claude Code?**

That behavior comes from the inline output limit, which you adjust with the `bashOutputMaxChars` setting. It sets how many characters of output from a successful Bash or PowerShell command go directly to Claude. Once the output exceeds the limit, Claude Code writes it to a file, and Claude receives a brief preview along with the path to that file.

The key needs Claude Code v2.1.261 or later and is accepted in user, project, local or managed settings. When you haven't set it, the limit is 30,000 characters.